# Lecture notes: four absences in Claude Tag events and what each one means

Missing data in the Activity Feed is easy to misread as "nothing happened". These notes cover Claude Tag events, which are recorded while the Compliance API is on. The Claude Tag API is in beta, for Claude Enterprise organizations only. A Bundle is called a proxy profile in event names.

**1. No repositories in a write access list.** A `ccr_agent_proxy_profile_updated` event describes repository access in `github_access_changes`. If the change added or removed an `owner/*` entry, the item names no repositories that gained or lost write access. The evidence is in `access_mode` and `previous_access_mode`. An `access_mode` of `all` means `owner/*` after the change, and the same value in `previous_access_mode` means `owner/*` before it.

**2. No Bundle ID on a rotation.** A `ccr_agent_proxy_credential_rotated` event lacks a Bundle ID after a sign-in or automatic renewal for an `oauth2_authorization_code` credential. The secret was replaced, yet the credential keeps its `id`.

**3. No credential event after a credential edit.** `ccr_agent_proxy_credential_updated` lists `display_name`, `auth`, and `host_constraint`, the feed's name for `allowed_hosts`. An edit that touches only `path_prefixes` isn't reported there. It records `ccr_agent_proxy_rule_updated` alone.

**4. Empty detail fields.** Suppose an organization uses a customer-managed encryption key or couldn't be checked for one. Its credential and rule events then keep their IDs, while fields such as `updated_fields`, `hosts`, and `methods` are empty for any change. This matters for rule events, where an empty `methods` otherwise means that the entry matches all methods. For the same organizations, Bundle events set `plugin_ids_incomplete` to `true`, and both plugin lists can be empty.